**Sending and receiving a vote in a collaborative Zoom App**

To share a change such as a vote for option A, a collaborative Zoom App first connects, then posts the change as a JSON string, and handles incoming changes in a listener that parses the payload back into an object:

```javascript
await zoomSdk.connect();

zoomSdk.addEventListener('onMessage', (event) => {
  const data = JSON.parse(event.payload);
  applyChange(data);
});

await zoomSdk.postMessage({
  payload: JSON.stringify({ type: 'vote', option: 'A' })
});
```

This use of `zoomSdk.connect()`, `zoomSdk.postMessage()` and the `onMessage` event is what the Zoom plugin's Collaborative Apps guide, in Anthropic's knowledge-work-plugins repository, names the SDK messaging pattern.